**Safety Cases API: 401, 403, or 404 when listing Safety Cases**

A request to list Safety Cases through the Safety Cases API can fail with a 401, 403, or 404 error. The troubleshooting action is identical for all three status codes: go through the steps for getting access to the Safety Cases API and compare your setup with each one. Cover every step instead of picking one based on which status code came back.